After two weeks of leave, a product manager returns to hundreds of unread messages. She needs to know what was decided about a launch and where it was discussed, and on Friday she has to present the regular weekly numbers.

If her team works in Type, a shared workspace for teams, the Type plugin for Claude covers both jobs. Its Claude marketplace listing says that users can search discussions and catch up on decisions, with links to the original threads, so she could open a thread and read a decision in its first wording. The listing also says that the plugin brings together data from connected tools, and it names two uses for that data: campaign analysis and weekly business reviews. Her Friday presentation is the second kind.